**I'm new to all this. In plain words, what is the trivago MCP server supposed to do for an AI assistant?**

The Trivago listing in the Claude marketplace gives its own plain summary. It says that the trivago MCP server "gives AI assistants an efficient way to help users find the right stay at the right price." That is the listing's claim about the product. In practice, the listing ties the summary to hotel and accommodation search: a user supplies travel dates and a location, and the server sends back tailored hotel options with prices from multiple booking sites, which the assistant can use in helping that person choose where to stay.